**Q: Which CloudBees Unify MCP Server tools deal with automation?**

The Claude marketplace listing for the CloudBees Unify MCP Server, a connector that gives AI agents access to the CloudBees Unify DevSecOps platform, shows seven tools whose names start with `automation_`. Two concern manual gates: `automation_approve_manual_gate` and `automation_reject_manual_gate`. Two are list tools: `automation_jobs_list` and `automation_pending_tasks_list`. The remaining three are `automation_rerun`, `automation_stop`, and `automation_trigger_by_branch`. Running and troubleshooting workflows is among the things the listing says an agent can do in CloudBees Unify through this connector.